Amara leads a small engineering team. A colleague tells her that their Model Context Protocol (MCP) weather server "went up yesterday", but she wants independent confirmation before announcing it in the company newsletter, and she wasn't at his terminal.

She can ask the MCP Registry directly. The Registry, which hosts metadata for MCP servers and is currently in preview, has an API whose `/v0.1/servers` endpoint accepts a `search` query parameter. Amara passes the server's name as the search value:

```bash
curl "https://registry.modelcontextprotocol.io/v0.1/servers?search=io.github.my-username/weather"
```

She replaces `io.github.my-username/weather` with the `name` from the team's `server.json`, the metadata file that `mcp-publisher publish` submitted. If the server was published, its metadata shows up in the JSON search results, and she can go ahead with the announcement.